**Q: `apc_` and `apr_` look nearly identical to me. Which is which in the Claude Tag API, and are they usable with any Bundle?**

`apc_` starts the ID of a Bundle credential, which is the `id` on a credential and fills `{credential_id}` in paths. `apr_` starts the ID of a domain entry, which is the `id` on a domain entry and fills `{domain_id}` in paths.

They aren't usable with just any Bundle. A valid credential ID or domain entry ID returns `404` when the Bundle named in the path doesn't hold it. Store each one beside its Bundle's `capp_` ID so that the pair stays matched when you build a path. The Claude Tag API is a beta for Claude Enterprise organizations only.